**At my last job we labeled claude.ai projects with cost codes. My new company uses Claude Console. How do I get the same kind of split here?**

Your previous employer was likely using project tags, a beta feature meant for Claude Enterprise organizations, in which a label such as `cost_code` set to `CC-4410` lets reports group usage and cost by code. A Claude Console organization takes a different route: it breaks cost down by workspace, using the Usage and Cost Analytics API. So the unit of attribution changes with the organization type. On Claude Enterprise you group by the tags on claude.ai projects, and on Claude Console you group by workspace.